How does Java code read a response field that the Claude API reference doesn't describe? With the Anthropic Java SDK, it looks the field up by name in a map of `String` keys to `JsonValue` entries, where `JsonValue` represents raw JSON. The response object hands over that map through `_additionalProperties()`. The lookup fits in one chain on a Messages call, given an `AnthropicClient` named `client` and request parameters named `params`:

```java
import com.anthropic.core.JsonValue;

JsonValue value = client.messages()
    .create(params)
    ._additionalProperties()
    .get("secretProperty"); // placeholder property name
```